# Troubleshooting link-mode command plugins in Claude Code

These entries apply to a marketplace plugin whose `command` source sets `"mode": "link"`. In that mode Claude Code copies nothing from the directory that the command prints. It fills the plugin's cache entry with links to the directory's top-level entries and reads the files where they are, with no hashing and no copy-mode size limits, which is why the mode suits very large output such as a rendered SDK export.

**The install is refused on Windows.** Link mode is not available on that platform. Change the entry to `"mode": "copy"`.

**The install fails and the directory contains symlinks.** Inspect the top-level entries. Any one of them that is a symlink to a location outside the printed directory fails the install.

**The plugin can't find its Node.js packages.** Claude Code skips the Node.js package dependency install for link-mode plugins. Have the tool print a directory whose `node_modules` already holds the needed packages.

**The plugin stopped working after a cleanup.** Every startup loads the plugin through the links, so the printed directory has to remain at its location for as long as the plugin is installed.

**The plugin is missing in one session only.** Check where the session began. A session started in the printed directory, or in any directory beneath it, doesn't load the plugin. Start Claude Code somewhere else.

**Files changed, but the version didn't.** The version of a link-mode plugin is built from the printed directory's real path and its top-level entries. The files inside those entries play no part. To signal new content, make the command print a new path.